**I've been running oncall-kit setup in a local Claude Code session. Can I finish the install from there?**

No. Phase 4 (Install) of the `oncall-setup` skill in Anthropic's oncall-kit only works from the Slack channel, although Phases 0–3 work either locally or in the channel. The phase starts with a connectivity checklist that humans carry out before anything else happens. First, run this in the on-call channel and in each alert channel that should be watched:

```
/invite @Claude
```

Second, an Owner adds the repo to the channel's access bundle. The skill assigns both steps to people, not to Claude.